**Why a fast mode request to an older Opus model returns an error**

An error in response to a fast mode request can come from the model version that the request targets. At the time Anthropic made fast mode available on Claude Opus 5, it also announced that one earlier version would answer fast mode requests with an error while continuing to work at standard speed. That version is Claude Opus 4.7, and anyone who wants to keep using it can do so at standard speed.